Data protected by a customer-managed key (CMEK) on Claude Platform is affected in three ways when your key management service, where that key is held, can't be reached. What was stored before the outage is unchanged. After the key stops working, Anthropic can't decrypt anything the key protects until the service can be reached again. Finally, any records that Anthropic is unable to encrypt during the outage are not kept.